With a tight quarter ahead, an engineering lead at an online retailer is reviewing the security work planned for her team's AI agents. A colleague suggests dropping one item, since several seem to overlap. She needs to know what each one is for.

Anthropic's guide "Zero Trust for AI Agents" assigns a separate role to each security capability. Identity enables attribution and access control. Observability reveals what happened, while behavioral monitoring detects anomalies. Input and output controls prevent attacks at boundaries. Integrity protections enable recovery, and defensive operations move at the speed of the threat.

The guide also addresses the proposed cut directly: "Skip one capability and attackers exploit the gap." Read against that list, observability and behavioral monitoring are not duplicates, because one shows what took place and the other spots anomalies. Removing either would leave the kind of gap that the guide warns about.